Moneytree, a personal finance plugin in the Claude marketplace, describes forward planning as one of its uses under the heading "Plan ahead with confidence". Its listing says that users can learn whether they are on track to stay financially healthy. It also says the plugin helps them prepare for the milestones that matter, giving a range from marriage to kids to retirement.